**Q: We live in Gmail and Docusign all day. Did Anthropic add ways for Cowork to hook into those, and what else came with them?**

Both were included. On February 24, 2026, Anthropic announced new connectors for Cowork, a connector being what links Claude to a tool you already use. The list included Google Workspace (Calendar, Drive, Gmail), Docusign, Apollo, Clay, Outreach, Similarweb, MSCI, LegalZoom, FactSet, WordPress, and Harvey. Anthropic says Cowork handles complex tasks best when it is connected to existing tools. It also says connectors are meant to help people move faster across tools, not to replace the expertise or software they rely on.